Planning a two-week rollout, the lead developer of a hotel concierge bot lists the tasks for moving Claude's safety data into a company bucket. She wants to know which task depends on another team and could stall the schedule.

For customer-owned storage on Amazon S3, part of Enterprise Frontier Safeguards (EFS, in beta) on Claude Platform, that task is the policy exception for Anthropic's AWS account, `804820989669`. It's needed only if her AWS organization has a resource control policy (RCP) that denies AWS STS actions to principals outside the organization. Without such an RCP, she drops the task.

Under such an RCP, skipping the change makes **Test setup** in the Claude Console fail at the IAM roles, and the test shows several failed checks. Another team often owns the change, so she should request it early and run **Test setup** afterward to confirm it worked.